**Decision guide: fix a Claude Code plugin error yourself, or report it?**

You installed a Claude Code plugin that someone else maintains, and it fails with a path error. The message shows who should act.

**Report it to the plugin's author** when the message says `path not read`, which concerns an MCP or LSP server file the plugin names. Do the same for `Plugin not loaded: its manifest ... was not read`, which concerns `.claude-plugin/plugin.json`. If the manifest message ends with `EACCES`, restoring your execute permission on the directories leading to the manifest is a step you can take yourself.

**Act on the operating system code** when the message says `path couldn't be checked`:

* `EIO` or `ESTALE`: the network mount holding the path is broken or stale, so remount the share.
* `EACCES`: a directory above the path blocks traversal, so restore your execute permission on those directories.
* `ELOOP`: a symlink points at itself or loops, so delete it or put a real folder in its place.

**Check how you added the marketplace** when `claude plugin install` reports `Cannot install my-plugin@my-marketplace: its marketplace entry path does not stay inside the marketplace directory`. For a plugin already installed, the equivalent is `failed to load` in `claude plugin list`, with `Plugin source path refused: ./my-plugin does not stay inside its marketplace directory`. If you added the marketplace from a direct URL to its `marketplace.json`, Claude Code downloaded that one file and no plugin files, so a relative entry has nothing to name. You can add the marketplace from its git repository instead, or ask the marketplace author to use another plugin source.